`meeting:read`, `meeting:write` and `meeting:master` are the Zoom meeting scopes (OAuth permissions) listed in the scopes reference of the Zoom plugin for Claude, in anthropics/knowledge-work-plugins. The first views meeting details. The second creates, updates and deletes meetings. The third grants full meeting access. Each has an admin version that covers all users in the account: `meeting:read:admin`, `meeting:write:admin` and `meeting:master:admin`.